`zoom_events_ticket_types:read` and `zoom_events_ticket_types:read:admin` are Zoom classic OAuth scopes, permissions an app requests, that the Zoom plugin's classic scopes reference describes as "View all event ticket types". Both cover three Zoom Events APIs: List ticket types, List registration questions for ticket type, and List registration questions for an event. The Zoom plugin belongs to Anthropic's knowledge-work-plugins repository.